**What comes back after setting a group's Claude Code managed settings?**

Writing a parser, need the response shape.

**Answer:** A successful `POST /v1/organizations/claude_code/managed_settings/rbac_groups/{rbac_group_id}` gives you a `BetaClaudeCodeRBACGroupManagedSettings` object. A 200 response looks like this:

```json
{
  "created_at": "2019-12-27T18:11:19.117Z",
  "rbac_group_id": "rbac_group_012rppKaSVsmTo6NqRDXQXNF",
  "rbac_group_status": {
    "type": "active"
  },
  "settings": {
    "foo": "bar"
  },
  "type": "claude_code_rbac_group_managed_settings",
  "updated_at": "2019-12-27T18:11:19.117Z"
}
```

The `type` value is `claude_code_rbac_group_managed_settings`. Next to it are the RBAC Group's ID in `rbac_group_id`, its status in `rbac_group_status`, the `settings` object, and the `created_at` and `updated_at` timestamps. The endpoint is part of the Claude Code Managed Settings API, which is in beta and available only to Claude Enterprise organizations.